**Goal plateaued: may I retarget on my own?**

*I'm running an eval hill-climb on a Claude app for a product lead who set quality as the goal. It has plateaued. Cost looks improvable. Can I just aim the next round there?*

Ask the lead first, since the person who set the goal may consider the work done. What you can propose is a change of target: choose the guardrail metric or perf field with the most headroom that hasn't been tried, which may be cost in your case, and point the analyzer at it for another round, under the constraint that gains already won don't regress.

Stop only when no metric has obvious room left, or report the best result so far and ask how to proceed.